**I read about changing Claude's tools in the middle of a conversation but can't picture when anyone would need it. Real use cases?**

Three situations come up typically, and in each the application makes the decision. The first is a mode switch, such as a user moving from planning to execution. The second is a resource becoming available: a database connects, so you surface its query tool with `tool_addition`. The third is revoking a capability, which you do with `tool_removal`:

```python
{"role": "system", "content": [
    {"type": "tool_removal", "tool": {"type": "tool_reference", "name": "send_email"}},
]}
```

A removal message must sit immediately before an assistant message or last in `messages`. The feature is in beta on the Claude API (`inline-tools-2026-09-15` or `mid-conversation-tool-changes-2026-07-01`), works on models such as Claude Opus 5.6 but not Claude Sonnet 5, and keeps the cached prefix intact.